The `start` skill of Anthropic's bio-research plugin includes a step called "Survey Available Skills," in which Claude is told to list the plugin's analysis skills. The list it gives has these entries:

- Single-Cell RNA QC
- scvi-tools
- Nextflow Pipelines
- Instrument Data Converter
- Scientific Problem Selection

This survey is Step 3, coming after the check of connected MCP servers.